**What's the side effect of enabling 30-day retention on a workspace just to try Claude Opus 5.6? Our Legacy ZDR doesn't cover the model.**

The setting applies to the whole workspace, not only to your Claude Opus 5.6 calls. Enabling it is the way to reach the model when your Legacy ZDR arrangement doesn't cover it: turn on 30-day retention for a workspace and call Claude Opus 5.6 from there. Legacy ZDR means any zero data retention arrangement other than Enterprise Frontier Safeguards ZDR.

Before enabling it, look at what else runs in that workspace. Any workload that needs Legacy ZDR has to be kept in another workspace, on a model that doesn't require retention.